Building the reply to a `read_page` or `screenshot` call by hand? With the browser use tool of the Claude API (`browser_toolset_20260801`), which lets Claude drive a browser your application runs, each result must repeat a field found on Claude's `tool_use` block. The requirement covers every `tool_result` for a browser call in the turn. The field to copy over is:

```json
"toolset_name": "browser"
```